Hannah reviews new software for a small property management team. A colleague wants Claude to work on the team's maintenance-request app, and she asks whether Claude's toolset is limited to adding things or also has tools concerned with problems and changes.

The app is on Bubble, and Claude reaches it through the Bubble MCP, which is in beta. Alongside its many tools whose names begin with `create_`, the Bubble MCP includes these four:

- `check_app_issues`
- `check_node_issues`
- `apply_changes`
- `acknowledge_undo_recovery`

Two of the names refer to checking for issues, one to applying changes and one to acknowledging an undo recovery. All four appear in the tool list on Bubble's page in the Claude marketplace. Bubble also says that users can fix what is off themselves in the Bubble editor, where everything Claude builds stays visible and editable.